Moving a scheduled job to a new cloud region seemed harmless to the team behind a ski-resort booking assistant. Since the move, each attempt to fetch a flagged guest conversation returns 403, even though the token and the code are unchanged.

The job's outbound address did change. On Claude Platform, if an organization has an IP allowlist, a Safety Cases API message read (a request to read a flagged message) has to be sent from an address on that list. The team should compare the job's new address with the allowlist and send the request from one that appears on it. If the address is already listed, the other 403 checks remain: the request needs an access token for flagged messages with the `flagged_messages:read` scope, and the token's user or service account needs the admin role.